Take-over is the technique for denying a tool call from the loop of the Claude SDK tool runner (beta). Inspect the call in the yielded message, then send the assistant message plus a `tool_result` for every call yourself, and limit the number of turns. In TypeScript:

```typescript
runner.pushMessages(
  { role: "assistant", content: message.content },
  { role: "user", content: toolResults }
)
```

Pushing only the assistant turn leaves the tools running. Take-over does not stop the function in Python or C#, and Go has none, so those three SDKs gate inside the tool function.